Ingrid is adding Claude to a Java tool that drafts replies for a library's help desk. Having signed in from her terminal, she started writing a helper to locate the saved token and pass it into her code by hand.

The helper is unnecessary. After `ant auth login`, the `ant` CLI stores an access token on the computer, and both the Claude SDKs and the CLI find it on their own. In the SDKs, a client created with no arguments uses the token. Java is the special case: Ingrid creates her client with `fromEnv()`.

Other credentials can take priority over the sign-in. When `ANTHROPIC_API_KEY` is set, the SDK and the CLI use it and don't look for a CLI sign-in, and a credential that code passes to the SDK comes before that variable. To use her sign-in, Ingrid passes no credential and leaves the variable unset.